The Roam Research connector has Claude load a graph's guidelines when it starts work in that graph, according to the connector's listing in the Claude marketplace. A graph's guidelines include the user's naming conventions, page structure and recorded preferences. The listing gives the aim as making Claude's reads and writes match how the person actually uses Roam "instead of imposing a generic format."